`anthropic.BetaManagedAgentsAgentToolset20260401Params` configures the agent toolset for a Claude Managed Agents agent in the Go SDK. A pointer to it is assigned to `OfAgentToolset20260401` inside an `anthropic.BetaAgentNewParamsToolUnion`. Its `DefaultConfig` field carries defaults such as the permission policy, and its `Configs` field is a slice of `anthropic.BetaManagedAgentsAgentToolConfigParamsUnion` with settings for individual tools.

```go
toolset := anthropic.BetaAgentNewParamsToolUnion{
    OfAgentToolset20260401: &anthropic.BetaManagedAgentsAgentToolset20260401Params{
        DefaultConfig: defaults, // anthropic.BetaManagedAgentsAgentToolsetDefaultConfigParams
        Configs: []anthropic.BetaManagedAgentsAgentToolConfigParamsUnion{
            {OfWebFetch: &anthropic.BetaManagedAgentsWebFetchToolConfigParams{Enabled: anthropic.Bool(false)}},
            {OfWebSearch: &anthropic.BetaManagedAgentsWebSearchToolConfigParams{Enabled: anthropic.Bool(false)}},
        },
    },
}
```